After an experiment, a fourth-grade teacher calls on whoever raises a hand, and the talk stalls at "it got bigger" without anyone saying why. The Sensemaking Discussion in the grades 3–5 science structure of Anthropic's `k12-lesson-plan-creation` skill addresses this in 10–15 minutes. It runs as Think-Write-Pair-Share and then moves to the whole class. The teacher chooses the order of student responses, starting with simple observations and building toward mechanistic explanations, the kind that say how and why something happens. The teacher also pushes explicitly toward the crosscutting concept (CCC), such as cause and effect, with a prompt like "What pattern do you notice in your data? What does that tell us about cause and effect here?"